**Three workspaces, one shared allowance**

Imagine an organization with three workspaces, each needing a route to MCP servers in a private network. Each route belongs to a single workspace, decided by the sidebar workspace picker in the Claude Console when the route is created. All three workspaces draw on the same allowance of up to 10 active routes for the organization. These routes are MCP tunnels, a research-preview feature of Claude Platform, and they are created on the **MCP tunnels** page at `platform.claude.com/workspaces/default/resources/mcp-tunnels`.